A film production assistant app pulls from a location database, a call-sheet tool and a weather feed, and its PHP dashboard only says "an integration failed." The producer wants to know which one, and why. The app runs on Claude Managed Agents (beta), where each service is a Model Context Protocol (MCP) server, and the needed details arrive in the `session.error` event that the session emits for a failing server.

The event's `mcp_server_name` (PHP and Java: `mcpServerName`) carries the name given to the server on the agent. It also includes a `retry_status`, written `retryStatus` in PHP and Java and `RetryStatus` in C# and Go. The error type is one of two values: `mcp_connection_failed_error` when the server could not be reached or the organization turned off the MCP connector, and `mcp_authentication_failed_error` when authentication failed.